**Payment mechanics for Claude API accounts**

Paying for the Claude API involves two separate questions: which payment instrument Anthropic accepts from an account, and where the account holder carries out the transaction. All payments are in US dollars.

The instrument depends on the type of customer. Standard accounts pay with a major credit card. Enterprise customers have more latitude, because they can arrange invoicing or another payment method. An enterprise finance department that settles its vendors by invoice therefore does not have to put API spending on a card, although invoicing is something the customer has to arrange.

The place for self-serve transactions is the Billing page of the Claude Console, located at `platform.claude.com/spending/billing`. That page does two jobs. It is where an account buys credits for the Claude API, and it is where the account manages its payment methods. A developer who needs to change the card on file and then purchase more credits does both tasks at the same address.

Credit purchases have a floor of $5 USD. A hobbyist who expects an experiment to cost only a dollar or two still has to buy at least $5 USD of credits, since the Console sells no smaller amount.

*Check your understanding*

1. Which Claude Console page handles both credit purchases and payment methods? The Billing page, `platform.claude.com/spending/billing`.
2. What is the least that can be spent in one credit purchase? $5 USD.
3. Who can arrange to pay by invoice? Enterprise customers. Standard accounts use major credit cards.